**Q: I'm building a Zoom integration with Claude and keep hitting numbered OAuth errors. Does the Zoom plugin have anything that explains them?**

Yes. The Zoom plugin is a partner-built Claude plugin for planning, building and debugging Zoom integrations, published in the anthropics/knowledge-work-plugins GitHub repository. Its oauth skill includes a reference file at `partner-built/zoom-plugin/skills/oauth/references/oauth-errors.md`. That file holds a table of Zoom OAuth error codes running from 4700 to 4741, and each row gives the error message, a possible cause and a recommended mitigation. A shorter quick-reference table pairs common symptoms, such as a redirect mismatch or an expired code, with the thing to check. The file credits Zoom's OAuth developer documentation, https://developers.zoom.us/docs/integrations/oauth/, for its content.